**Most dependable recipe for a "find the Submit button" tool on Claude, with no coordinate math afterward?**

Resize before uploading, so the image you hold is the one Claude processes.

1. Resize to the output of Anthropic's Python helper below (defaults are for the standard resolution tier; high-resolution-tier models use `max_edge=2576, max_tokens=4784`).
2. Send it unpadded. Claude pads images itself, and padding doesn't move the coordinate origin.
3. Ask explicitly: "Return the click point for the Submit button as `[x, y]` in pixel coordinates."
4. Apply the answer directly to the image you sent.

```python
import math


def count_image_tokens(width: int, height: int) -> int:
    return math.ceil(width / 28) * math.ceil(height / 28)


def resized_size(
    width: int,
    height: int,
    max_edge: int = 1568,
    max_tokens: int = 1568,
) -> tuple[int, int]:
    def fits(w: int, h: int) -> bool:
        return (
            math.ceil(w / 28) * 28 <= max_edge
            and math.ceil(h / 28) * 28 <= max_edge
            and count_image_tokens(w, h) <= max_tokens
        )

    if fits(width, height):
        return (width, height)
    if height > width:
        resized_h, resized_w = resized_size(height, width, max_edge, max_tokens)
        return (resized_w, resized_h)

    aspect_ratio = width / height
    lo, hi = 1, width
    while lo + 1 < hi:
        mid = (lo + hi) // 2
        if fits(mid, max(round(mid / aspect_ratio), 1)):
            lo = mid
        else:
            hi = mid
    return (lo, max(round(lo / aspect_ratio), 1))
```